# A Contract's Life in Order: What /review-contract Checks at Each Stage

The `/review-contract` skill belongs to the legal plugin in Anthropic's knowledge-work-plugins repository. Its guidance on term, termination and disputes can be read along the life of an agreement. The analysis is not legal advice.

**Initial term.** Claude is told to review the initial term. A long one with no termination for convenience is a common issue.

**Renewal.** Renewal terms, auto-renewal provisions and notice periods come next. Short notice windows are a listed problem, for example 30-day notice for an annual renewal.

**Dispute.** Review points are choice of law, the mechanism (litigation, arbitration or mediation first), venue and jurisdiction, arbitration rules and seat, jury waiver, class action waiver, and prevailing party attorney's fees. Common issues are an unusual or remote venue, mandatory arbitration under rules favorable to the drafter, a jury trial waiver without corresponding protections, and no escalation process before formal dispute resolution.

**Termination.** For convenience, the questions are availability, notice period and early termination fees. For cause, they are the cure period and what counts as cause. A missing cure period is a listed problem.

**Aftermath.** Effects of termination include data return, transition assistance and survival clauses, alongside the wind-down period and its obligations. The skill warns of inadequate transition assistance and of survival clauses that effectively extend the agreement indefinitely.

**Classification.** Step 5 places each deviation from the organization's playbook in one of three tiers. GREEN (Acceptable) covers clauses that match or beat the standard position, and minor, commercially reasonable variations that do not materially increase risk. One illustration is governing law in a well-established commercial jurisdiction close to the preferred one. GREEN items are noted for awareness and need no negotiation.